**Newbie question: the self-hosted Claude Managed Agents log shows `'server' has invalid keys:` followed by a setting name. Are these API keys that expired?**

No, the "keys" here are configuration settings. A message in the form `'server' has invalid keys: {setting}` tells you that the release you're starting has no setting with that name.

Remove the setting that the message names, then run the same command that failed. If you deploy on Kubernetes, open the server values file and look under `server.config`, which is where the settings are kept.